Claude for Healthcare, the plugin in the anthropics/healthcare GitHub repository, reaches its five hosted MCP servers at these URLs:

- CMS Coverage: https://hcls.mcp.claude.com/cms_coverage/mcp
- ICD10 Codes: https://hcls.mcp.claude.com/icd10_codes/mcp
- NPI Registry: https://hcls.mcp.claude.com/npi_registry/mcp
- Clinical Trials: https://hcls.mcp.claude.com/clinical_trials/mcp
- PubMed: https://pubmed.mcp.claude.com/mcp

Every address ends in `/mcp`, and the plugin references the servers from its `.mcp.json` file.